**How to change a database schema with the Neon connector for Claude**

A migration is a change to the structure of a database. The Neon connector for Claude can apply a migration on a temporary branch before it is committed, and the steps below show one way to build a schema change around that feature.

1. **Connect.** The connector uses OAuth. During authorization, you pick one of two access levels, read-only or full access.
2. **Look at what exists.** Ask Claude to inspect the table schemas involved. The connector's tools in this area include `get_database_tables`, `describe_table_schema` and `inspect_database`.
3. **Apply the migration on a temporary branch.** Describe the change in natural language and have it applied there first, so that committing remains a separate, later step.
4. **Check the result.** Claude can diff table schemas through the connector, whose tool list includes `compare_database_schema`. It can also run SQL and transactions on Lakebase Postgres, and `explain_sql_statement` is among the query tools.
5. **Commit.** Once the change looks right, commit the migration. The tool list has an entry named `complete_database_migration`, along with a similarly named one for query work, `complete_query_tuning`.

One warning from the connector's marketplace listing applies at every step: actions should always be reviewed and authorized before they are executed.